Groups retrieved through the Claude API carry a marker of their origin, and it reads either `direct` or `scim`. A script that wants to sort groups by the way they were created can fetch each one with Get Compliance Group (`GET /v1/compliance/groups/{group_id}`) and compare that string against the two values. The response field to inspect is `source_type`.